# Code review: TypeScript routing for a customer with downstream users

A platform on Claude Platform submitted this function. It picks the workspace and user profile for each request, and all types and names are the platform's own. EFS is Enterprise Frontier Safeguards.

```typescript
function route(customer: Customer) {
  return {
    workspace: customer.hasEfs ? "efs-on" : "efs-off",
    profileId: customer.profileId,
  };
}
```

**Blocking: the decision ignores who the request is for.** Some customers serve Claude to their own customers. For them, onboarding can give EFS to internal use only. This code sends their downstream traffic to `efs-on` too. Traffic without EFS must never enter that workspace, since EFS applies to every request there and the platform's bucket holds its safety data.

**Blocking: one profile ID is not enough.** Such a customer needs two user profiles, and the platform has to record which serves which purpose. One is set up through onboarding for internal use alone. The other covers all of the customer's own customers, treated together as a single customer without EFS.

**Question: where does "internal" come from?** An eligible customer who wants EFS tells the platform which requests are internal. The `internal` flag below should hold that answer.

```typescript
function route(customer: Customer, request: { internal: boolean }) {
  if (customer.servesOwnCustomers) {
    return customer.hasEfs && request.internal
      ? { workspace: "efs-on", profileId: customer.internalProfileId }
      : { workspace: "efs-off", profileId: customer.unmarkedProfileId };
  }
  return {
    workspace: customer.hasEfs ? "efs-on" : "efs-off",
    profileId: customer.profileId,
  };
}
```

**Out of scope.** No flag here can extend EFS to a customer's own customers. That is a question for the platform's Anthropic account team.